**Design note: Claude Code automation for a team repository**

*Context.* Our team is on a Team plan and hosts its code on GitHub. We want four kinds of help from Claude Code that do not depend on one developer typing at a terminal.

*Every pull request gets a first pass.* We will use Code Review, the Claude Code integration that reviews each PR automatically. Its purpose is to catch bugs before a human reviewer looks at the change.

*Pipeline work runs in CI.* The GitHub Actions integration runs Claude in the CI pipeline. Its uses are automated PR reviews, issue triage, and scheduled maintenance, and we are adopting it for triage and maintenance. If a repository moves to GitLab, the GitLab CI/CD integration does the same job there, so CI-driven automation remains available.

*The team shares one identity.* Claude Tag runs `@Claude` as the organization's shared identity, with access that an admin configures. It provides shared team access on Team and Enterprise plans, and our plan qualifies.

*Recurring jobs use a schedule.* For a daily review, we will create a scheduled task, which starts on a schedule and is set up by picking a frequency. Scheduled tasks can run in the CLI, in Desktop, or in the cloud, so the owner of each task must record which of the three it uses.

| Need | Feature |
| :- | :- |
| Automatic review of every PR | Code Review |
| Issue triage and maintenance in CI | GitHub Actions (GitLab CI/CD on GitLab) |
| Shared `@Claude` access | Claude Tag |
| Daily review | Scheduled tasks |